The scripts for a museum's audio guide are plain English prose, and the developer who sends them to Claude for rewriting keeps a spreadsheet of their sizes. Those figures came from `tiktoken`, which was already installed from an older project, and they run low.

`tiktoken` is OpenAI's tokenizer, a library that splits text into tokens for OpenAI models. On typical text it reports about 15-20% fewer tokens than Claude uses, and the shortfall is much bigger on code or non-English input. It should not be used to estimate Claude token counts at all.

The spreadsheet can be refilled from the Claude API's `count_tokens` endpoint (`POST /v1/messages/count_tokens`). In the Anthropic Python SDK, call `client.messages.count_tokens` with each script as a user message and record `input_tokens` from the response. Pass the model ID used for the rewriting, such as `claude-opus-5-6`, since counts differ by model.